**When Claude can't read a Slack thread link**

A pasted thread link sometimes leads Claude Tag to answer that it can't read it. Access depends on the channel the thread lives in. For a public channel, membership is required: Claude needs to be in that channel. For a private channel, its threads are readable by Claude only from within the channel itself. There are two ways forward. One is to forward the messages to Claude in place of the link. The other, for a public channel, is to go to the linked channel and run `/invite @Claude`.